403 Forbidden, when it comes from Get effective organization settings in Anthropic's Compliance API (`GET /v1/compliance/organizations/{org_uuid}/settings`), is the response to a Compliance Access Key that lacks the `read:compliance_org_data` scope. A key whose only scope is the retired `read:compliance_org_settings` falls into this group and is refused in the same way. For such a key, the fix is to create a new Compliance Access Key with `read:compliance_org_data` and send the request with it.